**Q: I keep hearing about RAG but have no picture of the moving parts. What does the Claude Academy Bedrock course have you build?**

The Claude Academy course "Claude with Amazon Bedrock" implements RAG (Retrieval-Augmented Generation) in Python as five steps, using a sample report as its document:

1. Chunk the text by section.
2. Generate an embedding, which is a numerical vector representation, for each chunk.
3. Store the embeddings in a vector database.
4. Generate an embedding for the user's query.
5. Search the vector database to retrieve the relevant chunks.

The first three steps work on the document, and the last two work on a user's question. The retrieved chunks can then serve as context for the language model. These five steps are the core workflow, and additional optimizations can improve performance in real-world scenarios.